Batch API batches are stored by Anthropic regardless of the workspace's Anthropic Human Review setting, which governs whether a small Anthropic team can review automated safety monitoring findings. Storage happens with the setting on and with it off. Workspaces that use Enterprise Frontier Safeguards (EFS) are included, and in those workspaces the organization's own team can't review batch requests.